**`sandbox.network.allowLocalPorts`**

`sandbox.network.allowLocalPorts` is a Claude Code sandbox setting added in version 2.1.352 on December 17, 2026. It let commands running inside the sandbox on macOS connect to specific localhost ports. The setting was introduced for macOS, and it grants access to particular ports on localhost that you choose.